**Q: I've written some MCP tools and want a public URL for them today without paying for anything. What does Anthropic's MCP plugin suggest?**

Look at Cloudflare Workers. The `build-mcp-server` skill, the entry point of the mcp-server-dev plugin in the GitHub repository anthropics/claude-plugins-official, ships a reference file named `deploy-cloudflare-workers.md`. That file describes Workers as the "Fastest path from zero to a live `https://` MCP URL." It gives three reasons: there is a free tier, no credit card is required to start, and deploying takes two commands. One trade-off comes with it. The scaffold is native to Workers and uses a different runtime from the skill's Express scaffold, so anyone who needs portability across hosts is advised to stay with Express.